**Q: Where does the effort setting live in Anthropic's Java SDK, and which import do I need?**

Effort belongs to `OutputConfig`, imported as `com.anthropic.models.messages.OutputConfig`. `MessageCreateParams.Builder` has no `.effort()` method of its own, so setting it takes two steps: build an `OutputConfig` that carries the level, then hand that object to `.outputConfig(...)` on the Claude API request.

```java
import com.anthropic.models.messages.MessageCreateParams;
import com.anthropic.models.messages.OutputConfig;

OutputConfig output = OutputConfig.builder()
    .effort(OutputConfig.Effort.XHIGH)
    .build();

MessageCreateParams params = MessageCreateParams.builder()
    .model("claude-opus-5-6")
    .maxTokens(16000L)
    .outputConfig(output)
    .addUserMessage("Find the race condition in this scheduler design.")
    .build();
```

The levels to choose from are `LOW`, `MEDIUM`, `HIGH`, `XHIGH` and `MAX`. On Claude Opus 5.6, used here, effort controls how deeply the model thinks, and it defaults to `medium` when unset.